**Retrying failed refreshes is risky after an archive**

A retry loop can end customer connections. If the workspace where a Linked billing app's customer tokens ran was archived prematurely, refresh attempts only fail for a while, but as soon as a new default workspace is selected, the next refresh ends that customer's connection. Refreshes for those customers must be halted immediately, and everyone who held a refresh token links again after the new workspace is set. In this Claude Platform OAuth beta feature, the error seen before a new default workspace is chosen is `invalid_grant`.